**How to reapply the EFS Terraform file to change review retention**

Suppose an Amazon S3 bucket for Claude Platform's Enterprise Frontier Safeguards (EFS) was created with the Claude Console's Terraform file, and review files (cases, summaries, notices and your responses) should now expire after 1000 days.

1. Know what moves. One lifecycle rule applies `review_expiry_days` to both current and noncurrent versions of every key beginning `review-`. A new number reaches files already stored. Objects in `transcripts/` and `review-summaries/` have rules driven by `transcripts_expiry_days`, with noncurrent versions gone 3 days later, so a summary follows whichever period is shorter.

2. Apply from the original directory, in the original region, with the original values:

```bash
AWS_REGION=us-east-1 terraform apply -var "bucket_name=<bucket name>" \
  -var "organization_id=<organization id>" -var "region=us-east-1" \
  -var "review_expiry_days=1000"
```

Include `user_profile_id` if the bucket belongs to one customer's user profile and your copy lacks the value.

3. If the ids differ, the apply halts harmlessly. `terraform_data.first_external_id`, a state-only resource with no AWS counterpart, remembers the first `organization_id` and `user_profile_id`; new ones would rename the IAM roles and sever Anthropic's access. The error prints the stored value, such as `anthropic-efs:<organization id>:<user profile ID>`. Retry with those ids, dropping `user_profile_id` if only one colon appears. Only an intentional switch calls for new `-var` values plus `"-replace=terraform_data.first_external_id"`.

4. Read the plan. `prevent_destroy` guards the lifecycle configuration, inventories and bucket policy, along with `BucketOwnerEnforced` ownership, the four public access blocks, enabled versioning and `aws:kms` default encryption (the setup's key, bucket key enabled). Terraform rejects deleting or replacing any of them while their blocks stay in the file.